While learning her way around Claude, an office coordinator made two throwaway projects named "test" and "test 2." She's on a free account, which can create a maximum of five projects, and she has no use for the experiments. She'd like to remove them while looking at her whole list, without opening each one.

The Projects page handles this:

1. Locate the project at claude.ai/projects.
2. Click the three dots ("..." button) on the upper right corner of the project.
3. Select "Delete" from the menu.
4. Click "Yes, delete" in the pop-up to confirm.

If she had archived either project, she would have to unarchive it first, because archived projects can't be deleted.